An IT director at a large software firm wants to know whether a company of similar size has given an AI assistant to every department, and what happened next. Jamf is one documented case. Jamf is a large North American software company that manages and secures Apple devices for more than 70,000 customers worldwide. According to Anthropic's customer Q&A with the company, Jamf rolled out Claude Enterprise across all 16 of its departments.

The rollout came first. After it, Jamf's engineering team found Claude Cowork, the product that gives Claude access to local files and lets it complete tasks autonomously. The team started replacing spreadsheets and checklists with guided, reusable workflows. Nick Benyo, a Software Engineer on Jamf's Enterprise AI and Automation team, described that work in the Q&A.